**The agentic loop in Claude API tool use**

An agentic loop is the part of a Claude API application that repeatedly runs the tools Claude requests and returns their results until Claude stops asking for more. It exists because real tasks often take several tool calls. A calendar agent on `claude-opus-5-6` might create one event, read the confirmation that comes back, and then create a second event. A program written on the assumption of exactly one call has no step that runs this second request. The loop keeps going for as long as the response's `stop_reason` is `"tool_use"`.